Over two years, the prompt behind a school's parent-newsletter assistant has grown. It states the tone rule three times, recounts the school's founding history, and asks Claude to explain its edits at the end. Teachers now complain about the wait.

On the Claude API, the fewer tokens the model has to process and generate, the faster the response will be. Both the input prompt and the expected output should be minimized while performance stays high. The developer keeps one copy of the tone rule, deletes the history as an unnecessary detail, and stops requesting explanations that nobody reads.

Cutting has a limit. Claude lacks context on the use case and might not make the intended inferences if instructions are unclear. The line saying that readers are parents of children aged five to eleven stays in, because it tells Claude something it needs and cannot be expected to guess.